# Ubuntu and CentOS package lists for the Zoom Meeting SDK, compared

The Meeting SDK Linux reference in the partner-built Zoom plugin (anthropics/knowledge-work-plugins) gives separate dependency lists for Ubuntu 22/23, installed with apt-get, and for CentOS 8/9, installed with yum. Several groups appear on both lists under different package names.

| Group | Ubuntu 22/23 | CentOS 8/9 |
|---|---|---|
| Build essentials | build-essential, cmake | cmake, gcc, gcc-c++ |
| XCB libraries | libx11-xcb1, libxcb-xfixes0, libxcb-shape0, libxcb-shm0, libxcb-randr0, libxcb-image0, libxcb-keysyms1, libxcb-xtest0 | libxcb-devel, xcb-util-devel, xcb-util-image, xcb-util-keysyms |
| Curl | libcurl4-openssl-dev, openssl, ca-certificates, pkg-config | openssl-devel, libcurl-devel |
| PulseAudio | libasound2, libasound2-plugins, alsa, alsa-utils, alsa-oss, pulseaudio, pulseaudio-utils | pulseaudio, pulseaudio-utils |

Ubuntu's X11/XCB group has eight packages and is labelled "required by SDK", while the CentOS XCB group has four. The curl rows also differ in their stated purpose. On Ubuntu the reference installs the four packages "For curl-based JWT fetching", meaning retrieval of a JWT token with curl, and on CentOS it labels its two packages "Curl support".

Audio runs on PulseAudio in both cases. The Ubuntu list adds the libasound2 and alsa packages, which the CentOS list does not name.

One heading belongs to the CentOS list alone: "OpenGL/Mesa (for runtime)". Under it the reference installs mesa-libGL, mesa-libGL-devel and mesa-dri-drivers.